A help-desk technician gets a puzzling ticket from a data analyst: in the terminal, Claude Code starts on the model that IT configured, but in the desktop app new sessions open on a different one.

This happens when the organization default model overrides user selection. In that case, new local sessions in Claude Desktop's Code tab start on the organization default whenever the user can select it, even though the `model` value from managed settings takes precedence in the terminal.

If the goal is to let users choose, removing the managed `model` key isn't enough. An administrator also turns off **Always start with the default model and effort level** in [**Organization settings > Models**](https://claude.ai/admin-settings/models), and turns it off again in every custom role that has its own default.